# Administrator's checklist: credentials and identity in Claude Desktop, November 2026

- [ ] **Review any rule that pins the macOS signing certificate.** Claude Desktop v4.23118.1 (2026-11-09) moved Claude Code to a newer Developer ID certificate. The Anthropic team is the same (Team ID Q6L2SF6YDW), so Team ID rules keep working. Pinned rules need the new certificate next to the old one.

- [ ] **Read the redacted config before passing it on.** In third-party (3P) deployments, v4.23118.0 (2026-11-05) added "JSON config (redacted)" to Setup on managed devices, for import into the Admin Console. API key, token and header values are masked. Look through URLs, arguments and text fields yourself.

- [ ] **Tell users what their own exports contain.** In 3P deployments, `claudeAiImport.exportEnabled` was changed in v4.23118.0 to add attached files, projects with their files, memory, scheduled tasks, saved skills, uploaded plugins, some preferences and local MCP servers. Any passwords or API keys in those items travel with the export. Sign-ins and the servers' variable values do not.

- [ ] **Collect organization IDs from the Console notice.** Where a 3P device profile sets `forceLoginOrgUUID`, v4.23118.0 added a dismissible notice for a saved Claude Console sign-in whose organization is missing from the list. That sign-in will stop working after a future update, and the notice gives the ID to add.

- [ ] **Check computers covered by the account block.** Version 4.23118.0 broadened the organization setting that blocks other accounts on a computer. Once a member has signed in there, the block also makes the Claude API key and Console sign-in and the computer's own third-party setup unavailable until it ends.